A support manager at a home-appliance company hears the same complaint from customers: they tap a link to get back into their conversation with an agent, and a web browser opens instead of the company's Android app. He asks the mobile team what is going wrong.

The Zoom plugin, a partner-built Claude plugin in the anthropics/knowledge-work-plugins repository, covers this case in its troubleshooting guide for the Zoom Contact Center Android SDK. When a rejoin link opens the browser but not the app, the guide gives the cause as a deep-link host or scheme mismatch. A deep link is a URL meant to open the app directly.

The guide's fix is to align the Android manifest's intent filters with the generated rejoin URL format. The team takes a real generated rejoin URL, compares its scheme and host with the manifest's intent filters, and corrects the filters to match.